**Hi all! We already track which models can give classifier refusals on bedrock-runtime, and now a second team is starting on Claude Platform on AWS. How different is their list?**

Take your Amazon Bedrock (bedrock-runtime) list and delete two entries, Claude Mythos 5.2 and Claude Mythos 5.1. What remains is the Messages API list for Claude Platform on AWS, nine models in total: Claude Fable 5.2, Claude Fable 5.1, Claude Fable 5, Claude Opus 5.6, Claude Opus 5.5, Claude Opus 5, Claude Sonnet 5.6, Claude Sonnet 5.5 and Claude Haiku 5.5.

Nothing gets added. The new team should detect these refusals, which come from safety classifiers that check requests and responses, by testing whether `stop_reason` is `refusal` before reading the content.